# Questions and answers: what reviewers of anthropic-sdk-csharp leave alone

`REVIEW.md`, the review instructions in the repository of the official Anthropic SDK for C#, names patterns that should not be reported.

**Should a reviewer ask for more validation?**
Generally not. Absent client-side validation, an absent runtime check of an API response and an absent runtime type check of input the caller's types cover are not findings, and none is to be suggested for idiom or robustness. The exceptions are a value that decides a security or permission question, and reading into an error body that may not be an object where the read would otherwise throw, with the fields read still passing through as-is.

**What about harm an application could do to itself?**
Whatever it can do to its own process, credentials or telemetry is excluded.

**Is bypassing a generated property acceptable?**
In code that must not throw, such as streaming, middleware or fallback code, a field may be read through `RawData`, `TryGetProperty` or another string key when the generated property would throw `AnthropicInvalidDataException` on an absent, malformed or unknown value. In `src/Anthropic/Helpers/Fallbacks`, `JsonObject` reads and edits of wire events are also fine, and they keep fields this version does not model.

**Which compiler-related patterns pass?**
Three do: a null-forgiving `!` in `src/Anthropic.Tests`, `#pragma warning disable CS0809` around a platform client's `[Obsolete(..., true)]` override, and a target-framework `#if` lacking an `#else` when it only adds an overload or passes an argument `netstandard2.0` lacks. A platform client is a class deriving from `AnthropicClient`.

**Is blocking on a task ever allowed?**
Inside a synchronous `Stream` or `Dispose` override it is. Elsewhere, `.Result`, `.Wait()` or `.GetAwaiter().GetResult()` on an unfinished task is reported as Important.